**I've been deciding rules in the code-modernization plugin's live progress pane. My understanding is that the `modernize-review` command shares the same file. True, and what's in it?**

True. The pane's review deck (`/modernize-review-pane`) and the `modernize-review` command of this Claude Code plugin both write `analysis/$system/RULE_REVIEWS.json`, where `$system` is the system's name. The command merges answers into it and changes an earlier entry only when a new answer replaces it.

```json
{ "system": "<name>", "version": 1, "reviews": {
    "RULE-004": { "verdict": "confirmed", "at": "<ISO time>", "title": "<the rule's title>", "note": "<their words, optional>" } } }
```

The `reviews` object is keyed by rule id. Each entry holds `verdict`, `at` (an ISO time), `title` and an optional `note`.